**`browserFallback`**

`browserFallback` is an option that Claude Desktop v19.28495.1 (2026-12-15) added to `inferenceIdpOidc` and `inferenceGatewayOidc` for third-party (3P) deployments. It applies to the `broker` sign-in flow, which uses the operating system's account broker. With `browserFallback` set to `true`, sign-in continues in the browser when that broker is missing or fails. Two conditions go with it: register the redirect URIs of both flows first, and leave `resource` unset.